A lab technician, Oksana, wants Claude to query an older equipment-logging service. Its remote MCP (Model Context Protocol) server uses Basic authentication, and she holds the credentials already base64-encoded.

She adds the server by URL as a custom connector and supplies the credentials in the `Authorization` request header, a fixed value that Claude stores and sends on every request. How she enters it depends on the form of the **Add custom connector** dialog.

Under **Request headers**, Claude adds no scheme or prefix, so the value is `Basic ` followed by the base64-encoded credentials:

```
Basic <base64-encoded credentials>
```

Where the dialog shows **Send as**, she chooses **Authorization (no prefix)** for Basic. The **Authorization: Bearer** choice is the wrong one here, because it adds the `Bearer ` scheme. An OAuth connection can't have `Authorization` as a request header, since OAuth uses that header.